**Questions Owners Ask About Disruption from the Claude Desktop Extension Allowlist**

The desktop extension allowlist lets Owners and Primary Owners of Team and Enterprise plans choose which desktop extensions their organization can use. These answers cover how changes to it affect people who are already working with extensions.

*Where is the switch?*
In Claude Desktop, click your initials or name in the lower left corner and open Organization settings > Connectors. On the "Desktop" tab, toggle Allowlist on.

*When should I flip it?*
Off-hours are worth considering. Between enabling the allowlist and finishing it, a user's installed extension may be turned off, so completing the setup while few people are working keeps the disruption small.

*Will users have to reinstall what gets turned off?*
Not if the extension came from the in-app registry. After you add it to the allowlist, it turns back on the next time the Claude desktop app checks the list. This recovery applies only to registry installs; an extension installed from a file stays off until the user installs the allowlisted registry copy.

*Does updating one of our custom extensions mean removing it first?*
No. A custom extension, uploaded as an MCP Bundle (`.mcpb`), can move to a new version without removal and reinstallation. In `manifest.json`, raise the `version` field above the currently uploaded version and keep `name` exactly as it was, because a different name produces a new custom desktop extension. Then select "Upload new version" from the kebab menu in the custom upload pane and upload the file.